The settings screen of a crossword-construction tool offers two controls: a switch labeled "reason first" and a slider for how many tokens the reasoning may use. The developer is now pointing the tool at Claude Fable 5.1 and must decide what those controls map to.

Neither carries over directly. Adaptive thinking is the one thinking mode that Claude Fable 5.1 has, and it is always on, so the switch has no off position to represent. In adaptive thinking the model itself decides how much to think. The slider mirrors extended thinking, the manual mode in which `budget_tokens` sets the amount, and that mode belongs to earlier models.

The control that remains is the `effort` parameter, which steers thinking depth and defaults to `high` for Claude Fable 5.1 on the Claude API. One effort selector can replace both widgets.